**Q: How long should a CLAUDE.md be? Is there a number?**

Aim for under roughly 200 lines. Claude Code prepends `CLAUDE.md` to every turn, so each line in the file takes up context-window space on every message you send, even though prompt caching lowers the dollar cost after the first turn.

Treat the 200 lines as a budget. If you have something new that needs to go in and the file has no room left, something old has to come out first. Good candidates for removal are notes that are no longer true and notes whose purpose you can't remember. It also helps to add a note only after correcting Claude twice on the same thing.